`bash_code_execution_tool_result` is the block that reports the outcome of a Bash command run by the Claude API's code execution tool. It follows a `server_tool_use` block named `bash_code_execution`, and its `tool_use_id` matches that block's `id`. Its `content` has type `bash_code_execution_result` and holds `stdout`, `stderr`, `return_code`, and a `content` list.

```json
{
  "type": "server_tool_use",
  "id": "srvtoolu_01B3C4D5E6F7G8H9I0J1K2L3",
  "name": "bash_code_execution",
  "input": {"command": "ls -la | head -5"}
},
{
  "type": "bash_code_execution_tool_result",
  "tool_use_id": "srvtoolu_01B3C4D5E6F7G8H9I0J1K2L3",
  "content": {
    "type": "bash_code_execution_result",
    "stdout": "total 24\n...",
    "stderr": "",
    "return_code": 0,
    "content": []
  }
}
```